A city parks department collects maintenance requests in Slack, and its developer wants Claude to open a separate conversation beneath each new post. Claude Tag's `thread` reply mode does this: it starts a session in a thread under each new top-level message from a workspace member, though some messages don't start one.

```json
{"settings": {"reply_mode": {"type": "thread"}}}
```

Before sending this through the Claude Tag API (beta, header `experimental-claude-tag-2026-10-21`, Claude Enterprise organizations only), she should rule out the channels where `thread` is never available:

- a channel where Claude hasn't been used, even one that the same request sets up
- a code channel, meaning one started from another channel
- a channel shared with another organization or across workspaces

The mode might also be unavailable to the organization altogether. A brand-new requests channel needs Claude to be used in it first.